**Q: I started a Code session in Claude Desktop on 3P. I assumed it was tied to that app, but can I pick it up from Claude Code in my terminal?**

You can. Claude Code in the terminal can resume a Code session that began in either Claude Desktop on third-party (3P) or standard Claude Desktop, since **Code** in both modes and the terminal keep transcripts in the same `~/.claude/` folder.

Know where the conversation goes before you resume it. The terminal sends the earlier conversation to the provider that the terminal uses. If your terminal is set up with a different provider from the one configured for Claude Desktop on 3P, that provider receives the session's history.